# A local check passes, but the portal asks about reuse terms

A freelance translator named Paulo wrote a small plugin for managing glossaries. On his machine, Claude Code's `claude plugin validate` command printed `✔ Validation passed`, so he expected an easy submission to the Claude plugin directory. He had never stated the terms under which others may use his work, and the developer portal's **Validate** report came back with **License missing**.

The directory requires a license before it lists a plugin, and this finding blocks submission. The local command missed it because it only checks that files are well-formed, not the directory's requirements. Paulo has two ways to fix it, and either one is enough: add a `LICENSE` file to the plugin folder, which is the folder containing `.claude-plugin/plugin.json`, or set `license` in `plugin.json`, the plugin's manifest.